# Troubleshooting: SSH remote sessions on a Claude Desktop device configured by the Enterprise Admin Console

These entries apply to a Claude Desktop device that had a managed profile or registry policy and has moved to an organization's Enterprise Admin Console configuration. Several symptoms come from the interval at launch before the app downloads that configuration.

**A managed connection is missing from the environment picker just after launch.**
Connections defined in the console's `sshConfigs` don't exist on the device until the download completes. Afterwards, the picker offers the console's connections together with any in Claude Code's managed settings on the device. A connection that only the old profile defined doesn't return, so add it in the console.

**A host is treated differently right after launch than later.**
Until the console's configuration arrives, Claude Desktop uses the `sshHostAllowlist` in Claude Code's managed settings on the device. Once it arrives, the console's list takes over. If the console shows the list as **Not set**, the Claude Code list continues to apply; the profile's list is never the fallback.

**The app isn't using the SSH client that the console names.**
No client is pinned before the download, whatever the console sets. Windows devices connect with the built-in client, and macOS and Linux devices with their OpenSSH client. After the download, `sshTransport` and `sshClientPath` take the console's values, and either key that the console leaves unset takes its default.

**SSH connections fail on Windows after you set `sshClientPath` in the console.**
Check which program the path names. On Windows, a client named by the console's `sshClientPath` makes the connection only when it is Microsoft's OpenSSH. If `sshTransport` is `system-openssh`, any other client causes SSH connections to fail. Point the path at Microsoft's OpenSSH.